A `speed: "fast"` line means different things on Claude Opus 4.6 and Claude Opus 5.6. Claude Opus 4.6 can accept this fast mode setting and still run the request at standard speed, so the line may have survived in older code. Claude Opus 5.6 bills such requests at premium prices on platforms where it has fast mode, and returns an error where fast mode isn't available. Remove `speed` to remain at standard speed after migrating.